Anthropic's clinical-trial-protocol skill, in the anthropics/healthcare repository, treats loss to follow-up (LTFU) and withdrawal as two different things. Loss to follow-up is passive, meaning the study team cannot contact the participant. Withdrawal is active, meaning the participant declines. The skill also sets a threshold for the LTFU label: it does not apply until all contact attempts have been exhausted. Claude writes this distinction into protocol subsection 7.3 when it carries out Step 3 of the skill.